Infor M3 tools, as the Claude for Manufacturing plugin describes them, follow a fixed naming pattern:

```
M3_<program>_<transaction>
```

An example is `M3_MNS150MI_GetUserData_CurrentUser`. The name of the server that provides these tools differs from one company to another, but the `M3_` tool names stay the same. The plugin counts an ERP connector, whether for M3 or for Oracle NetSuite, as live only when its tools exist in the current session and return.